Should it stay on forever? A developer of a legal-intake questionnaire bot on `claude-opus-5-6` added one setting during an incident, the Claude API's "bound to a different conversation" 400 errors vanished, and the bug that rewrites earlier messages never got fixed.

The setting is `thinking.block_binding.prefix_mismatch_behavior: "drop_block"`, sent with the beta header `anthropic-beta: thinking-binding-controls-2026-08-01`. It discards thinking blocks that became invalid because earlier content changed. Two uses are intended: carrying existing conversations along while they hold a change that is being fixed, and planned drops, such as after a summary the developer's own code writes. Masking a change the code keeps making is not one of them, and dropping can cost more and affect quality and latency.

The developer should fix the rewrite so the history is append-only. A conversation can stop sending `"drop_block"` once the invalid blocks are out of its history.